**Default reach of a Claude Tag custom connector**

A Claude Tag custom connector, which links Claude to a service missing from the **Add a connector** list, has one of two starting states when it is added from the **Claude's connectors** tab. If its host isn't on that tab yet, the connector is on in every workspace and channel once the admin saves it. If its host is already listed under **Custom hosts**, the new credential starts off everywhere until the admin chooses where it applies.